**Q: We only have a Claude Console organization, no Enterprise plan. If I point a script at the Compliance API, will it get chat transcripts and files back?**

Expect activity records. Reading an organization's activity records is what the Compliance API offers a program, and reading chats and files is an additional capability that applies in Claude Enterprise, the kind of organization used for Claude apps such as claude.ai. A Claude Console organization is the kind used for building with the Claude API.

Check the age of your credential too. In a Claude Console organization, a Console Admin API key can read activity records through the Compliance API if the key was created after the Compliance API was turned on. Only admins create those keys.